Access Transparency can become enabled, either across an entire organization or in just one workspace, as a result of attaching an encryption key. The key in question is one that the organization creates in AWS KMS, Google Cloud KMS, or Azure Key Vault so that Anthropic can encrypt certain stored Claude data with it. Such a key is known as a customer-managed encryption key (CMEK).